**We have a platform team and are weighing running our own sandbox for Claude's programmatic tool calling. What are we signing up for?**

Running your own sandbox is the self-managed sandboxed execution approach to programmatic tool calling, the pattern in which Claude writes code that calls your tools. You gain safe programmatic tool calling on your own infrastructure and full control over the execution environment.

The cost is engineering effort. Such a system is complex to build and maintain, and your team has to manage both the infrastructure and the inter-process communication. It is the right choice when security is critical and Anthropic's managed solution, where Anthropic runs the containers and executes the code, doesn't fit your requirements.